**Q: We're rolling back self-hosted Claude Managed Agents and restoring the database. I want to write down our normal workspace retention setting. Can I take it from the old release's files?**

Avoid those: they can lack the setting or hold an older value. Read `CMA_SANDBOX_WORKSPACE_KEEP` in the newer release's `.env`. On Kubernetes, find `dispatcher.retentionDays` by running this for each release of the sandbox chart:

```
helm get values <release> --namespace <namespace>
```

A `0` there may be temporary, set for a pause, a rollback, or a restore. If so, note the value from before it. When you can't find the value at all, note `0`, unless you're sure that nobody set one.